After the last lesson on hooks, a learner working through Claude Academy's introductory lessons on Claude Code has two items left. One is a short quiz listed at 3 minutes, and the other is a completion badge that follows it. That quiz, the single one in Claude Code 101, is named "Course quiz".